Living World Kit Lite for RPG Maker, the oasis-b plugin for Claude, names six parts of an RPG Maker MV or MZ project as its territory: events, switches, items, maps, the database and plugins. According to its marketplace listing, Claude looks for bugs across these parts and gives its explanations "in the words of the editor," meaning the vocabulary of the RPG Maker editor.